**Bug report says Claude's answer ended at "the best option is proba". What chops a response off like that?**

*We added a small `max_tokens` last week to stop long replies.*

That setting is the likely cause. In the Claude API, `max_tokens` is a hard limit on the length of the generated response. It does stop overly long outputs, but once the response reaches the limit, the API cuts it off wherever it happens to be, perhaps mid-sentence or mid-word.

Treat it as a blunt technique whose output might need post-processing before you display it. It's usually most appropriate for multiple-choice or short-answer responses, where the answer comes right at the beginning. For replies that build toward a conclusion, ask Claude in the prompt to be concise.